Members of a coworking-space app link their calendar so that an assistant on Claude Managed Agents can book rooms. The settings screen says "linked" long after some links have been retired or have stopped renewing, and members learn this only when a booking fails.

Those logins are stored as credentials in a Managed Agents vault, and vault credentials emit four webhooks:

- `vault_credential.created`: the credential was created.
- `vault_credential.archived`: it was archived, directly or via vault archival.
- `vault_credential.deleted`: it was deleted, directly or via vault deletion. Nothing is left to fetch, so treat the event as final.
- `vault_credential.refresh_failed`: an MCP OAuth credential failed to refresh.

Subscribe to all four in Console under Manage -> Webhooks and update the screen by credential ID:

```python
# Python SDK; event comes from client.beta.webhooks.unwrap()
if event.data.type == "vault_credential.refresh_failed":
    ask_member_to_relink(event.data.vault_credential_id)  # your own function
```